**I'm new to audio programming. When the Zoom Video SDK on Windows gives me a chunk of raw audio, can I ask it for the rate and whether it's mono or stereo?**

You can, through two methods on `AudioRawData`, the object that carries each chunk of raw audio. `GetSampleRate()` returns an `unsigned int` with the sample rate, which the Zoom plugin's raw audio capture guide lists as usually 32000. `GetChannelNum()` also returns an `unsigned int`, where 1 means mono and 2 means stereo.

```cpp
unsigned int sampleRate = data->GetSampleRate();
unsigned int channels = data->GetChannelNum();
```

The example class in that guide, found in Anthropic's knowledge-work-plugins repository, reads both values and logs them on the first callback.